**We're moving from Claude Sonnet 5.5 to Claude Sonnet 5.6 on the Claude API. Should I redo my estimate for the automatic tool prompt?**

The change is one token. When a request includes `tools`, the API adds a special system prompt that enables tool use. With `tool_choice` set to `auto` or `none`, that prompt is 286 tokens on Claude Sonnet 5.5 and 285 tokens on Claude Sonnet 5.6. The Opus pair matches: Claude Opus 5.5 uses 286 tokens and Claude Opus 5.6 uses 285. These numbers assume at least one tool is provided, and they leave out your tool definitions and any `tool_use` or `tool_result` blocks.